An insurance claims tool receives policy PDFs, typed statements, damage photos and datasets, and its developer wraps every stored file in the same message structure. That shortcut doesn't match how Claude takes files. After a file is uploaded with the Claude Files API, its type decides which content block, meaning which typed element of a Messages API message, refers to it:

| File | MIME type | Block |
| --- | --- | --- |
| PDF | `application/pdf` | `document` |
| Plain text | `text/plain` | `document` |
| Image | `image/jpeg`, `image/png`, `image/gif`, `image/webp` | `image` |
| Datasets, others | Varies | `container_upload` |

The policy PDFs and typed statements therefore go in `document` blocks for text analysis. Damage photos go in `image` blocks for image analysis. Datasets go in `container_upload` blocks, which send them to the code execution tool for data analysis and visualization.